The `.List()` methods of the Anthropic Go SDK, such as `client.Messages.Batches.List()`, fetch a single page from a Claude API list endpoint. They return a standard response object with the items in `page.Data` and with helper methods such as `.GetNextPage()`. Manual paging loops while `page != nil`, requests the next page at the end of each pass, and checks `err` afterward:

```go
page, err := client.Messages.Batches.List(context.TODO(), anthropic.MessageBatchListParams{
	Limit: anthropic.Int(20),
})
for page != nil {
	for _, batch := range page.Data {
		fmt.Println(batch.ID)
	}
	page, err = page.GetNextPage()
}
if err != nil {
	panic(err.Error())
}
```